On a train, Ingrid is debugging with Claude Code while connected to her team's hosted error tracker. The train enters a tunnel, the connection drops, and she is about to close the terminal and start over.

She can leave the session open. The tracker is a remote Model Context Protocol (MCP) server, and when one drops mid-session, Claude Code first tries to reconnect it up to five times. In an interactive session like hers, the `/mcp` panel, which lists MCP servers, shows the server as pending during those attempts.

Should all five attempts fail, Claude Code marks the server as failed. When the server has to be authorized again, the panel marks it as needing authentication instead. Once the train is out of the tunnel, Ingrid can open `/mcp` and reconnect the failed server from there.